`docker ps --filter label=cma-server.sandbox` prints the sandbox containers of a self-hosted Claude Managed Agents Docker Compose stack, the containers in which agent tools run:

```bash
docker ps --filter label=cma-server.sandbox
```

Timing affects the output. A sandbox container exits about a minute after a turn ends, and the next message in the session starts a new one. When nothing is listed, ask the agent for another tool call, such as running `hostname` with the bash tool, and repeat the command while it is replying.